**Looking for a plugin's helper in the suggestion list**

Elena, new to a web agency, has enabled the team's plugin and been told it includes a code reviewer and a security checker. She types `@` expecting those plain names and sees longer entries with colons in them.

Those entries are the right ones. In Claude Code, typing `@` opens a typeahead from which she can pick a subagent, a specialized assistant that Claude then runs for one task. Subagents from an enabled plugin are listed under their scoped name, which puts the plugin's name first:

- `my-plugin:code-reviewer` is the `code-reviewer` agent from `my-plugin`.
- `my-plugin:review:security` is the form used when the plugin organizes its agents into subfolders, here `security` inside `review`.

Elena selects the scoped entry, types her request after it, and Claude writes the subagent's task prompt from her message.